**More sandbox time than the code seemed to need**

A developer notices execution time for a script that ended almost instantly, and also for a request in which no code ran at all. Both follow from how the Claude API bills its code execution tool when `web_search_20260209`, `web_fetch_20260209` and their later versions are absent. The request with no tool call included files, and those get loaded onto the container in advance, so time is billed anyway. The quick script met the 5-minute minimum on execution time.